A developer at a nonprofit is writing a small HTTP client to attach her organization's Claude Tag Bundle to Slack, and she is unsure which headers the request should carry. The Attach Bundle endpoint of the Claude API is in beta and accepts two optional headers, `anthropic-version` and `anthropic-beta`. Anthropic's example request sends the version `2026-10-21` and the beta value `experimental-claude-tag-2026-10-21`, and it authenticates by passing the API key as a bearer token in the `Authorization` header. Because the body is JSON, the example also sets the content type. Her client can send the same set:

```
Content-Type: application/json
anthropic-version: 2026-10-21
anthropic-beta: experimental-claude-tag-2026-10-21
Authorization: Bearer $ANTHROPIC_API_KEY
```